The Corporate Counsel Plugin, named `corporate-legal` in Anthropic's claude-for-legal GitHub repository, supplies workflows for in-house corporate counsel. Its work is divided into four practice areas, which the plugin calls modules: M&A deals, board and corporate secretary, public company governance, and entity management. A user does not have to switch on all four. Each person activates only the modules that apply to their role.